**Q: I prototyped Claude Managed Agents on the Claude API. If I redeploy on Amazon Bedrock, can I count on identical behavior?**

Don't assume so. Amazon Bedrock does offer Claude Managed Agents, but some features and session behavior there differ from the Claude API. The same caveat applies to the other two cloud platforms.

Claude Managed Agents is available in four places, and it has beta status in every one:

- Claude API
- Amazon Bedrock
- Claude Platform on AWS
- Claude Models on Google Cloud (Anthropic managed)

Amazon Bedrock and Claude Platform on AWS are separate entries, so be clear about which one you are targeting. Before moving the prototype, check that platform's differences against the features and session behavior you rely on.